A department head who approved a migration plan wants a stricter condition before the second phase begins, and she types it into the chat. With the code-modernization plugin that will not take effect. The approver steers execution by editing `MODERNIZATION_BRIEF.md`, the file written by modernize-brief: an edited criterion is honored, a chat message is not.

Her edit should be a checkable condition, never a state. "All P0 rules in Phase 1 proven equivalent" is a criterion, while "P0 rules proven" is a claim. P0 rules are those the system's core purpose depends on or that are costly if wrong. An entry criterion might read "pilot playbook approved".

The build commands treat criteria as binding. They may tick a box or add a note but never reword a criterion. A change they propose goes on a `Proposed revision:` line for her.